A developer on a field-inspection app lets inspectors upload a brief voice note and wants the words on screen straight after the upload, with no job to check on later.

For this, the Scribe Transcription Pipeline use case in the partner-built Zoom plugin for Claude (anthropics/knowledge-work-plugins) describes fast mode of Zoom AI Services Scribe, a service for transcribing input that is already a file. Fast mode is the variant for one short file when an immediate response is needed, and both conditions describe the voice note. The endpoint is:

```text
POST /aiservices/scribe/transcribe
```

In the use case's flow, the developer generates a Build JWT (the credential type the flow uses) before submitting the request, then persists the transcript output. If inspectors began sending long recordings or many files, the matching variant would be batch mode at `POST /aiservices/scribe/jobs`.